Nadia, an editor at a cookbook publisher, built a Claude Code shortcut that should read her style sheet each time it runs. The results suggest the style sheet is never loaded.

In a Claude Code slash command, the `@` syntax references a file and loads its contents. For file references that are not working, the testing guide in the plugin-dev plugin's command-development skill (anthropics/claude-plugins-official) lists three checks:

```bash
# Check @ syntax
grep '@' .claude/commands/my-command.md

# Verify file exists
ls -la /path/to/referenced/file

# Check permissions
chmod 644 /path/to/referenced/file
```

The `grep` line runs on the command file and prints every line containing `@`, so Nadia can see how the reference is written. The other two lines run on the referenced file, which here is her style sheet: `ls -la` confirms that it exists at that path, and `chmod 644` sets its permissions.